**Q: claude api key, where do i get one?**

In the Claude Console. API keys for the Claude API are created there, so your organization needs a Claude Console account first. Organizations interested in building with the Claude API can create that account, and key creation is one of the tasks it covers, along with adding users to the team, setting up billing, and experimenting with Claude on the Workbench.

Before you build with the key, note that access to the Claude API is subject to Anthropic's Commercial Terms of Service.